**Q: I put `minimumVersion` in managed settings expecting outdated Claude Code installs to stop launching, but I'm not sure that's what it does. Which key blocks startup?**

You need a different pair of keys. `minimumVersion` is a version floor for updates: it prevents auto-update from installing a version below your org-wide minimum.

Blocking startup is the job of `requiredMinimumVersion` and `requiredMaximumVersion`. These define an org-approved range, and Claude Code refuses to start when the running version is outside it.

Choose `minimumVersion` to govern what auto-update installs, and choose the required range to govern which versions may run. All three keys go in Claude Code managed settings, the policy that administrators deploy for the organization.